The Clio plugin for Claude includes a drafting capability that turns legal research into written work. Four document types are named in its listing: memos, letters, clauses and motions. A user can revise a draft by continuing the conversation, and can then export the result in either of two formats, Word or PDF.